**Alpha mask format in the Zoom Windows Meeting SDK**

The alpha buffer is the extra data that a `YUVRawDataI420` frame carries when alpha channel mode, the SDK's background-removal feature, is enabled. According to the raw video capture guide in the Zoom plugin, part of Anthropic's knowledge-work-plugins repository, the buffer holds a grayscale mask. White (255) is the foreground, meaning the participant's body. Black (0) is the background to be removed. Gray values handle edge blending.

```cpp
char* alphaBuffer = data->GetAlphaBuffer();
unsigned int alphaLen = data->GetAlphaBufferLen();
```